# Questions and answers: confirming a Claude Tag change took effect

Claude Tag is Claude in Slack. A bundle is a set of access, such as credentials and repositories, that can apply to all of Slack, a workspace or a channel.

**How can I tell from admin settings that a bundle reached a new place?**
Look from both sides. On the bundle's page, **Where it applies** should name the place. On the place's page, the **Claude's access** table should have a row for the bundle.

**What shows that it works in practice?**
Run a test task in the pilot channel and confirm that it uses the bundle's connections. Then open the connected service's audit log, where the action should be recorded under your service account.

**Which configured text should Claude be reading in that channel?**
It reads the custom instructions of the channel's scope chain (Slack, workspace, channel) joined together, the instructions of every bundle that applies there, and the `CLAUDE.md` of any repository it clones.

**Can I test a channel's instructions in a DM?**
No. Claude doesn't read a channel's instructions in a DM or in a different channel, so test in the channel itself.

**When does a saved custom instruction start to apply?**
It applies to sessions that begin after the save. New threads get it right away, and a thread already running keeps the earlier text. The channel's top level picks it up on the next channel message, when Claude replaces the channel's session.

**How do I see the text directly?**
Open a new thread and ask Claude to repeat its admin instructions.